**Q: A deploy changed the description of our `search_orders` tool while users had chats open. What should those open chats send now?**

That depends on whether the `inline-tools-2026-09-15` beta is available to you. On Claude models with preserved thinking, such as Claude Haiku 5.5 or Claude Fable 5.2, each `thinking` block's `signature` records the set of `tools`, so rewriting a definition under the same name invalidates reasoning. With the beta, send the changed definition by value. Without it, the recommendation is to freeze each tool's text for the life of the conversation: store the `search_orders` definition each chat started with and replay it. That text will be stale, but the thinking remains valid.